https://platform.claude.com/workspaces/default/agents/create/ opens the visual agent builder in the Claude Console. The page is for creating and configuring agents for Claude Managed Agents, and it lets a developer iterate on the configuration interactively before any code is written. The Console agent builder is in beta on every model, so that status does not depend on which model the agent uses.